**Q: Odd one. I got a `ccr_agent_updated` activity listing only `is_virtual` as changed, and nobody on my team remembers editing that Claude Code agent. All we did was bind a proxy profile. What happened?**

The binding can explain it. In the Compliance API activity feed (`GET /v1/compliance/activities`), `ccr_agent_updated` normally records a change to a Claude Code agent's configuration. It is also emitted when an auto-provisioned agent is promoted to a configured one, and in that case `updated_fields` holds `["is_virtual"]` alone.

Two actions cause that promotion: an update request targeting the agent, or binding an agent proxy profile (a named, reusable bundle of access policy) to it. If your agent had been auto-provisioned, binding the profile promoted it and produced this event.